Not every organization can manage Claude's tool access in Slack from code. The endpoints that find Bundles (named sets of access for Claude), attach them to Slack channels or workspaces, change their instructions and detach them are open to Claude Enterprise organizations alone. These endpoints still have beta status. They belong to the Claude Tag API, and the beta header that goes with them is `experimental-claude-tag-2026-10-21`.